The Motherboard connector for Claude is strictly read-only. Through it, Claude cannot create anything in a company's Motherboard workspace, change anything there or delete anything. It also cannot take actions or post messages. What the connector does allow is reading and searching the service tickets, equipment records, SOPs (standard operating procedures) and service manuals kept in Motherboard, a service knowledge platform for field service teams.